**Continue in cloud**

**Continue in cloud** is an item in the **⋯** menu of a session in the Claude Desktop Code tab. The menu opens after the session title or on the session's row in the sidebar. The item starts a cloud session with your conversation carried over as a summary. Before you confirm, a dialog states whether your files move too and whether the original session is archived once the cloud one is ready. Sessions that run over SSH or in WSL can't be moved this way.